Britt DeJohn, SVP of Operations at Impel, is quoted in Anthropic's customer story on how the company's support reps spend the time they get back from Claude-based triage agents. Impel builds vertical AI solutions for automotive dealers and OEMs. Its triage agents read open cases against account history and draft resolution notes, and the time this frees goes to platform migrations and to what DeJohn calls "plenty of side quests."